Findings from the managed Claude Security product, the Enterprise-plan service that monitors connected repositories, can be viewed inside a Claude Code session. This applies when the organization uses that product, and the way to do it is the Claude Security plugin's `/claude-security:hosted` command. The feature has requirements and risks that should be read first. Both appear under the heading "Findings from hosted Claude Security" in the plugin's documentation in the `anthropics/claude-plugins-official` GitHub repository.